File checkpointing in the Claude Agent SDK is used in three steps. First, enable it in the SDK options. Second, capture checkpoint UUIDs from the response stream; these are the UUIDs of the user messages for prompts that start a turn. Third, when files need restoring, call the rewind method with one of those UUIDs. The method is `rewindFiles()` in TypeScript and `rewind_files()` in Python.